**What a Claude Code marketplace repository allows**

A Claude Code plugin marketplace is a repository or directory whose `.claude-plugin/marketplace.json` file lists plugins for others to install. Three properties are worth knowing before you build one. The repository does not have to be public; a private one works, and people with access can register it. The catalog can list as many plugins as you like. Finally, an administrator is able to require the marketplace on every machine.